Without programmatic access, a fresh 90-day server certificate for an MCP tunnel on Claude Platform (research preview, Docker Compose) comes from the key, CA and extension file already in `mcp-tunnel/data`. The first command builds a signing request from the existing key, and the second signs it with the existing CA, whose registration in the Claude Console stays as it is. `TUNNEL_DOMAIN` must be exported if the shell is new.

```bash
openssl req -new -key data/tls.key -out /tmp/server.csr -subj "/CN=${TUNNEL_DOMAIN}"
openssl x509 -req -in /tmp/server.csr -CA data/ca.crt -CAkey data/ca.key -CAcreateserial -out data/tls.crt -days 90 -extfile data/tls.ext
```

The file replaced is `data/tls.crt`.